What goes in the client constructor? An engineer porting a museum's audio-guide script writer to OpenShift has started a helper that opens the pod's token file and hunts for an argument to pass it through.

No helper is needed. In a self-managed Kubernetes pod configured for Workload Identity Federation (WIF), which exchanges the pod's projected service account token for an Anthropic access token, the Anthropic Python SDK client takes no arguments. It reads `ANTHROPIC_IDENTITY_TOKEN_FILE`, `ANTHROPIC_FEDERATION_RULE_ID`, `ANTHROPIC_ORGANIZATION_ID`, `ANTHROPIC_SERVICE_ACCOUNT_ID` and `ANTHROPIC_WORKSPACE_ID` from the pod's environment. The workspace variable is required when the federation rule covers multiple workspaces.

```python
import anthropic

client = anthropic.Anthropic()

message = client.messages.create(
    model="claude-opus-5-6",
    max_tokens=1024,
    messages=[{"role": "user", "content": "Hello, Claude"}],
)
print(next(block.text for block in message.content if block.type == "text"))
```

This request goes to `claude-opus-5-6`, and the last line prints the first text block of the reply.